**Four signals that plugin automation should not trust**

Scripts written against the Plugins API for Claude Enterprise sometimes act on a convenient signal that does not mean what it seems to. Each entry names the signal and its replacement.

**The plugin's scan result and timestamp.** With content scanning on, a version can be stored and wait for its scan before members are served it. The plugin's `content_scan` does not describe that waiting version, and storing it might leave `updated_at` as it was. Java and PHP spell these `contentScan` and `updatedAt`, while C# and Go use `ContentScan` and `UpdatedAt`. Fetch the version itself, normally the newest, from `GET /v1/organizations/plugins/{plugin_id}/versions/{version}`.

**Matching pointers.** A loop that runs until `served_version_id` (what members get) equals `latest_version_id` (the newest version) may never end, because a failed scan or an upload that cancels the wait can leave the version unserved for good. Do not poll for a match. While scanning is on, a waiting version is served only when its own `content_scan` reads `completed` with `pass` or `warn`, and it then normally goes live with no one selecting it.

**A remembered unpinned state.** A script that once saw `served_version_pinned: false` on an organization-owned plugin should read it again. If a member or an administrator publishes a version into the plugin, that version is served and pinned when the publish goes through. From then on, a new version uploaded through the API is stored but not served until someone chooses it.

**A member's departure.** Removing someone from the organization does not remove their plugins, which remain listed under their `user_id`. They can remain after the account is deleted as well. Find them with the `owner_user_id` filter, then review them and remove them explicitly.